**Slack's own identifiers for a channel under another workspace**

Slack's own identifiers for a channel under another workspace are available in the Anthropic Terraform provider through a single read-only attribute named `slack`. It belongs to the part of the `anthropic_beta_claude_tag_slack_workspace` resource called `sources`, which reports the settings level each setting comes from. Whether the setting is `enabled`, `environment_id` or `guest_policy`, the level that contains `slack`, and nothing else, is `slack_grid_channel`. For the on-or-off setting, the path reads:

```text
sources.enabled.slack_grid_channel.slack
```